The log line `memory is running out` from a Claude Code self-hosted runner on Linux means that less than 10% of the memory limit of its container or machine remains before the kernel starts killing processes. A runner executes cloud sessions on your own hosts in a self-hosted environment (public beta, Team and Enterprise plans). Add memory or reduce `--capacity` to fix it. The limit is exposed to Prometheus as `claude_code_self_hosted_runner_memory_limit_bytes`, and the approximate remaining amount, on Claude Code v2.1.347 or later, as `claude_code_self_hosted_runner_memory_available_bytes`.